**Does Anthropic's financial advisor plugin have a template for the note I send a prospect after intake?**

Yes. Claude for Financial Advisors, Anthropic's plugin in the GitHub repository anthropics/claude-for-financial-advisors, includes one in its prospect-intake skill. The file is `skills/prospect-intake/templates/what-to-expect-template.md`, and it produces a document titled "What to Expect — [Prospect Name]". A header line beneath the title records the date the document was prepared and the advisor's name:

```markdown
# What to Expect — [Prospect Name]
**Prepared:** [date] · **Advisor:** [name]
```

The bracketed items are placeholders that get filled in for each prospect. The plugin is a reference implementation for Claude Cowork that is not actively maintained and is provided AS IS, without warranty.